Scaling Zoom's root element to 0.95 is the suggested remedy when the Zoom UI is larger than the viewport in Client View of the Zoom Meeting SDK for web. The scale is combined with fixed, full-viewport positioning:

```css
#zmmtg-root {
  position: fixed !important;
  top: 0 !important;
  left: 0 !important;
  right: 0 !important;
  bottom: 0 !important;
  width: 100vw !important;
  height: 100vh !important;
  transform: scale(0.95) !important;
  transform-origin: top center !important;
}
```

In the Meeting SDK troubleshooting guide of the partner-built Zoom plugin for Claude, this rule is the fix for a cropped or off-screen toolbar.